**Troubleshooting Claude Code telemetry: the backend holds content that the raw API bodies don't**

*Symptom.* You log raw Anthropic Messages API traffic from Claude Code to disk and compare those files with what arrived in your OpenTelemetry (OTel) backend. For sessions in Code Mode, the backend contains output that appears in none of the body files.

```bash
export CLAUDE_CODE_ENABLE_TELEMETRY=1
export OTEL_LOGS_EXPORTER=otlp
export OTEL_LOG_RAW_API_BODIES=file:/var/log/claude-bodies
export OTEL_LOG_TOOL_DETAILS=1
```

*First check: are you reading the right files?* With the `file:<dir>` value, Claude Code writes untruncated bodies to `.request.json` and `.response.json` files under the directory. It also appends one line to `index.jsonl` there for each response it logs. That line carries no message content, so searching `index.jsonl` for a piece of output finds nothing. Search the body files instead.

*Likely cause.* In Code Mode, code can read output without returning it to Claude, and the raw bodies can lack that output. When either `OTEL_LOG_TOOL_DETAILS` or `OTEL_LOG_TOOL_CONTENT` is set, the backend can still receive it. The configuration above sets the first of the two, which can explain the difference.

*Resolution.* Treat the two tool variables as a separate review in Code Mode. `OTEL_LOG_TOOL_DETAILS=1` adds tool input arguments and parameters, and `OTEL_LOG_TOOL_CONTENT=1` adds tool content to trace spans. Both are off by default. Decide on each by looking at what it can send, because inspecting the bodies alone doesn't show you everything.

*If the directory is empty.* `OTEL_LOG_RAW_API_BODIES` takes effect from your shell, user settings, or managed settings. Claude Code ignores it in project and local settings.